Four Claude Code commands each report on one part of the active configuration. `/hooks` shows active hook configurations. `/mcp` shows connected MCP servers and their status. `/permissions` shows the resolved allow and deny rules currently in effect. `/status` shows the active settings sources, including whether managed settings are in effect. They serve as follow-ups to `/context` when you need detail on a specific area.